**Q: I run Claude Code with an API key from the Claude Console instead of an Enterprise login. Does the BAA treat that differently?**

Yes. Claude Code with a Claude Console API key is eligible under Anthropic's Business Associate Agreement (BAA) only with zero data retention (ZDR) enabled, and ZDR is for qualified accounts. Without ZDR, that setup isn't eligible.

The Enterprise login has one more option. Claude Code in the terminal via Claude Enterprise sign-in is eligible either with ZDR or with the HIPAA configuration, which the Primary Owner applies to Claude Code (local mode) and Cowork (local mode). That second route doesn't make API key usage eligible.